A product manager at a small startup is sure that her table has a field for each customer's plan, yet the PostgreSQL database insists that the field does not exist. She typed the name in double quotes as `"Plan_Type"`, while the table calls it `plan_type`.

For "column not found" errors, the `sql-queries` skill in Anthropic's Data Analyst plugin directs Claude to verify column names against the schema, meaning the database's definition of its tables and columns. Two things are checked: typos and case sensitivity. The second one matters here because PostgreSQL is case-sensitive for quoted identifiers, so a quoted name has to match the column's capitalization. Writing the name as the schema has it solves her problem:

```sql
SELECT user_id, created_at, plan_type
FROM users
```

When a data warehouse MCP server is connected, the plugin lets Claude explore schemas and table metadata directly.